**Q: Shortcut to see sessions from my other worktrees in Claude Code's resume list?**

Press `Ctrl+W` in the session picker, the list that `claude --resume` opens. It widens the list to all worktrees of the repository. To go wider, press `Ctrl+A`, which shows sessions from every project on this machine.

You need these keys because Claude Code stores sessions per project directory. The default view is limited to sessions from the current worktree, plus sessions started elsewhere that added the current directory with `/add-dir`. Use `Ctrl+W` when the conversation belongs to the same repository, and use `Ctrl+A` when it came from a different project.